**Analytics additions in the Anthropic Java SDK, 3.23.0 to 3.25.0**

Organization plugin analytics gained plugin IDs in Anthropic Java SDK 3.23.0 (2026-12-16). The analytics users report gained each user's tagged request count in version 3.24.0, also dated 2026-12-16. User analytics gained connector file upload and download counts in version 3.25.0, which was released on 2026-12-18.